Before any real request from Anthropic arrives, a developer on a recipe-translation tool wants a test fixture for the parser that will read it.

In Enterprise Frontier Safeguards (beta) on Claude Platform, the request is a Safety Case, written to `review-cases/<id>.json` in your Case bucket (Amazon S3 path):

```json
{
  "schema_version": 1,
  "id": "rvc_01Hq3Zt8KpWv5NcR2yLbXs7D",
  "status": { "type": "open" },
  "created_at": "2026-11-23T18:42:07Z",
  "updated_at": "2026-11-23T18:42:07Z",
  "workspace_id": "wrkspc_01AbCdEfGhJkLmNpQrStUvWx",
  "policy_categories": ["cyber"],
  "enforcement_action": null,
  "transcripts": [
    {
      "item_id": "msg_01XFDUDYJgAACzvnptvVoYEL",
      "object_key": "transcripts/flagged/4da8b33b-8235-3151-ffb5-1e5cc2230505/MESSAGE_SOURCE_PUBLIC_API_SAMPLING_CALL-msg_01XFDUDYJgAACzvnptvVoYEL.json"
    }
  ],
  "derived_data_object_keys": []
}
```

Both timestamps are UTC: `created_at` is when Anthropic sent the case, and `updated_at` is when it last updated the file. `derived_data_object_keys` lists the object keys of any extra files Anthropic adds about the case, and is an empty list when there are none. `schema_version` is the format's version, and a later version can add fields, so the parser should accept keys it doesn't recognize.